Claude Tag's GitHub and GitLab connections rely on different mechanisms. On GitHub, Claude works through an installed app, the Claude GitHub App, which serves as Claude's own GitHub identity. GitLab access has no installed app and uses a service-account token instead. The app linking and install steps on the GitHub side are therefore not how GitLab is set up; GitLab has its own configuration procedure.